# Same setup, different Claude Code version: what changed

Two machines with matching configuration can behave differently when their Claude Code versions differ. These thresholds explain several such cases.

**Model support.** Newer models have a version floor, below which requests fail with `"thinking.type.enabled" is not supported for this model`. Opus 4.7 requires v2.1.111 and Opus 4.8 requires v2.1.154. Sonnet 5 starts at v2.1.197, Opus 5 at v2.1.219, Opus 5.5 at v2.1.280, and Sonnet 5.5 at v2.1.284.

**v2.1.242.** Until this release, running above `high` effort with extended thinking off displayed the API's raw message, `API Error: 400 output_config.effort 'xhigh' is not supported when thinking is disabled on this model. Use effort 'high' or below, or enable thinking.`

**v2.1.251.** Earlier versions sent the chosen effort level unchanged, and Opus 5 turned down every request above `high` while thinking was off. Claude Code now sends `high` to Opus 5 and to other models it knows reject that combination.

**v2.1.287.** An advisor model is attached to the main model's requests only when it ranks at least as high. Older versions ranked some pairs the other way. They declined to activate a Sonnet 5.5 advisor for an Opus 4.7 or Opus 4.8 main model, which is accepted now, and they attached an Opus 4.8 advisor to Sonnet 5.5, which now counts as less capable.

**v2.1.299.** A failed streaming request that Claude Code re-sends without streaming is held to 64,000 output tokens, a limit `CLAUDE_CODE_MAX_OUTPUT_TOKENS` cannot raise. Before this version, a reply truncated there ended as though complete. It now shows `Claude's response exceeded the 64000 output token maximum for a request sent without streaming`.